An end customer can be represented on Claude Platform without Anthropic receiving any identifying information about them. What your integration works with instead is an opaque identifier carrying the prefix `uprof_`. Your customer-serving code obtains it by sending `POST /v1/user_profiles`, and the record this call creates, standing for exactly one end customer, is called a user profile.